**Steps for `This organization already has an active connection`**

A `user_profile_already_linked` description beginning `This organization already has an active connection` calls for a search in Claude Platform OAuth linked billing (beta). Open platform.claude.com/customers/user-profiles and look for another profile of the customer marked **Linked**. Anthropic doesn't show which organization a profile is linked to, so confirm with the customer that it's theirs. If one turns up, bill through it, or unlink it and have them approve again with the refused profile. If none does, they may have selected another customer's organization; send them to approve again and check their selection.